An informatics lead supports two groups, one of chemists and one of biologists. Before recommending an AI connection for their research software, he wants to know where its scientific knowledge would come from, and whether it reaches more than a single system.

The Revvity Signals AI listing in the Claude marketplace addresses this when it describes the Signals AI MCP Server, the server behind the listing. According to the listing, that server combines two things. One is foundation-model reasoning, meaning the reasoning done by the AI model. The other is what the listing calls "trusted scientific intelligence".

Three sources of that intelligence are named: Signals, ChemDraw and BioDesign. The listing adds "related scientific systems" without naming them. The lead can therefore compare the three named systems with what his groups use, keeping in mind that this description is the listing's own claim.